A regional events coordinator wants a small app to track venue bookings, but she has never written code and has no developer to ask. Spring.new is built for people in her position. It is a platform that enables business teams to build custom applications through natural language prompts, which means she would describe the app she wants in ordinary sentences instead of programming it. The platform uses Claude, Anthropic's AI model, running on Google Cloud's Vertex AI. According to Anthropic's customer story about the company, this setup lets anyone build sophisticated applications without coding expertise and eliminates traditional development bottlenecks. The story lists Spring.new as a small company located in North America and names the Claude Platform as the Anthropic product it uses.